# Worked example: a proposal moves through an MCP Working Group

Suppose a Model Context Protocol (MCP) Working Group has eight active WG Members, the group's sustained contributors. One of them, Ines, proposes a significant design change. SEP-2149 (Final, created 2025-01-15, kept as a record of the design as accepted) sets the route to a binding decision: lazy consensus, then a formal vote, then escalation. Each step is attempted before the next.

**Step 1: lazy consensus.** This is the default. The proposal is announced with a clear deadline of 10 days because it is significant; a minor item would need a minimum of 5 days. Silence counts as consent, so an unblocked proposal is accepted at the deadline. On day six Tomas, another WG Member, blocks it. His objection has to be documented, and it has to propose an alternative or give clear criteria for resolution.

**Step 2: formal vote.** The block triggers a vote. A request from a Lead, or from three or more WG Members, would also have triggered one. Quorum is 50% of active WG Members, which is four here. If all eight vote and the result is 5 to 3, a routine matter passes by simple majority, while a scope change fails because it needs a 2/3 majority. Votes are documented with rationale. Any feedback from a Core Maintainer is advisory unless explicitly stated as binding.

**Step 3: escalation.** Imagine that only three WG Members take part. Without quorum the vote resolves nothing, and the same holds for a vote that does not pass or whose result is contested. The Lead documents the decision, the options considered and the points of disagreement, then presents them to the Core Maintainer group with a clear ask. An initial response should arrive within 5 business days.